**`scope_id` as the link between a session and its output files**

`scope_id` limits a Files API list to the files of one Managed Agents session, and it works under a Managed Agents beta header. It pairs with the session's output directory: whatever the agent writes to `/mnt/session/outputs/` can be downloaded with the Files API. Because `scope_id` is a beta Files feature, SDK code reaches it through the beta namespace, such as `client.beta.files` in Python, and passes the beta there (in Python, in `betas`) rather than calling the stable `client.files`.